The Google Drive connector, once turned on in a Claude conversation, gives Claude four ways to look at the user's files. Claude can search the Drive, list recent files, check a file's details along with who it's shared with, and read a file's content. Reading has a limit: when a file is very large, whatever its type, the content that reaches Claude can be incomplete.